A lawyer who has just installed Anthropic's privacy-legal plugin (repository anthropics/claude-for-legal) wants to try it on a feature before spending time on setup. When the config file `~/.claude/plugins/config/claude-for-legal/privacy-legal/CLAUDE.md` is missing or contains `[PLACEHOLDER]`, the use-case-triage skill explains that the profile is what tailors the results, and it offers two choices. She can run `/privacy-legal:cold-start-interview`, which takes 2 minutes, to configure her practice profile and then get triage fitted to it. Or she can say "provisional", and the skill triages against generic defaults: US jurisdiction, middle risk appetite, lawyer role and no playbook. In that case every output is tagged `[PROVISIONAL — configure your profile for tailored output]`, so she can see what the skill does before committing to setup.